**Letting users browse before they sign in**

Some MCP servers mix tools that anyone can use, such as browsing a product catalog, with tools that need an identity, such as reading an order history. A Claude connector that uses OAuth normally asks each person to sign in as soon as they add it. A server can avoid that by gating only its protected tool calls: the connection and the tool listing bypass the gate, public tools run anonymously, and sign-in waits until Claude invokes a protected tool. This pattern is called lazy authentication, or mixed auth.